Sisense MCP turns a plain-language business question asked in Claude into numbers: Sisense builds the query, runs it and returns the result. The user can chart that result and then refine the chart by adding a filter, switching the chart type or breaking a metric down another way. Each turn in the conversation builds on the one before it.